**Last time we relaxed the account block, people had to quit Claude Desktop twice. Is that still needed?**

It depends on the version. Before Claude Desktop 6.28899.2, standard Claude Desktop applies the change at its next start, and a user might need to quit and open the app twice, which matches what you saw.

Otherwise, a change that allows more accounts is applied without a restart. This holds for the **Block other accounts after a member signs in** switch and for the **Allowed organizations** list, both set in the Enterprise Admin Console. The device still has to receive the change first, which happens when a user next uses Claude Desktop there while signed in to your organization.